**The `POST /webhooks/zoom` handler in the Zoom plugin**

`POST /webhooks/zoom` is the Express route in the Zoom plugin's webhook example, in Anthropic's knowledge-work-plugins repository. It reads `event` and `payload` from the request body. For a `user.activated` event it takes the user ID from `payload.object.id` and looks it up in `pendingUsers`, the Map of users awaiting activation. A match clears the timeout, removes the entry and resolves the waiting promise with status `active`. Every request gets an HTTP 200 reply.

```javascript
app.post('/webhooks/zoom', (req, res) => {
  const { event, payload } = req.body;
  if (event === 'user.activated') {
    const userId = payload.object.id;
    const pending = pendingUsers.get(userId);
    if (pending) {
      clearTimeout(pending.timeout);
      pendingUsers.delete(userId);
      pending.resolve({ ...pending.user, status: 'active' });
    }
  }
  res.status(200).send();
});
```